**My code has used `web_fetch_20250910` for ages and I thought it was the only web fetch version for Claude. Are there newer ones, and do they take the same settings?**

There are three later versions. The `tools` array of the Claude Messages API also accepts web fetch with type `web_fetch_20260209`, `web_fetch_20260309` or `web_fetch_20260318`, and the `name` stays `web_fetch` for each one. All three take these optional fields: `allowed_callers`, `allowed_domains`, `blocked_domains`, `cache_control`, `citations`, `defer_loading`, `max_content_tokens`, `max_uses`, `strict` and `url_sources`. That is the same list `web_fetch_20250910` has. A declaration that uses only the shared fields works with any of the three types:

```json
{
  "type": "web_fetch_20260209",
  "name": "web_fetch",
  "allowed_domains": ["example.com"],
  "max_uses": 5
}
```